**Q: What can a Claude Tag channel manager actually change?**

Four things, for a Slack channel assigned to them. A channel manager, an Enterprise plan member who sets up Claude in specific channels without the Owner role, can:

- Set the channel's default model
- Add repositories
- Manage credentials and plugins in the channel's bundle, which holds access that Claude uses there
- Edit channel instructions

Every other setting at `claude.ai/admin-settings/claude-tag` stays with Owners. If someone needs more than those four tasks, an Owner on the Enterprise plan can delegate most of the remaining settings through the **Claude Tag Admin** permission, which is granted in a custom role.